Lucía supports researchers at a biotech startup. In a settings export she sees that the company-wide baseline for highlighted connectors in the Claude Science app went from `true` to null, and she wonders whether that means everything is now off.

It does not necessarily mean that. The entry comes from the `updates` array of a `ClaudeOrganizationSettingsUpdated` activity, returned by the Claude API's `GET /v1/compliance/activities`:

```json
{
  "type": "claude_science_featured_connectors_default_changed",
  "current_value": null,
  "previous_value": true
}
```

This type records a change to the organization-wide default for featured connectors in the standalone Claude Science desktop app. A boolean says whether featured connectors not set individually are on for members. A null `current_value` means this change removed the organization-wide default, so the plan default applies. A null `previous_value` would mean no default was set beforehand and the plan default applied then.